**MeisterTask template skills and pre-built workflows**

MeisterTask, a work management platform listed in the Claude marketplace, says in its listing that it offers template skills and pre-built workflows alongside its MCP server, the connector between a MeisterTask workspace and an AI assistant. The listing states that they cover the most common MeisterTask use cases, and it marks the range with two examples: "from project kickoff to task breakdown." It presents them as a way to get started fast.